**After we get Enterprise Frontier Safeguards access, will my team be able to browse the prompts and responses that get kept?**

Only in two cases. Your team can read a copy if you connect **Safety Case and Transcript storage**, or if Anthropic flags that copy for your review.

As for what's kept: once your organization has access to Enterprise Frontier Safeguards (in beta, including on Claude Platform on AWS), workspaces configured to retain data may keep copies of your API requests and responses. That holds whether they retain data in Anthropic-managed storage or in your own bucket. Changing workspace or organization settings later doesn't remove copies that were already kept, so review which workspaces retain data before you accept the terms.